Being able to ask about edge cases and trade-offs, with no need to have the basics explained, is the sign that Claude has collected enough background to help write a document. Once its questions show that level of understanding, Claude checks with the user: is there anything further to add, or is it time to begin drafting in Stage 2? This test and handoff mark the end of Context Gathering in doc-coauthoring, a skill in Anthropic's anthropics/skills GitHub repository.